**Opening a session in the console on your own server**

After a first session on a self-hosted Claude Managed Agents Compose stack, you can open that session in the console on your server. An agent running the setup for someone should do this step only on request. The step changes how Compose is invoked from then on: every `docker compose` command needs `COMPOSE_FILE=docker-compose.yml:docker-compose.oidc.yml`. In a shell that drops variables between commands, repeat the assignment as a prefix each time.